**Grep and Glob with a symlinked `path` in Claude Code**

Grep and Glob are among Claude Code's file-reading tools, and each takes a `path` argument that names where to search. When that argument goes through a symlink, the tools search the directory that it resolves to. Claude Code applies `Read` deny rules, the permission rules that block file reads, to that resolved directory, so the rules are checked against the place the search actually runs.